HTTP 403 came back on all calls, even though OAuth consent had succeeded, in a test against Sentry's own organization. Other organizations may see something different, since the response varies with configuration. Until a manual run shows otherwise, any organization with enforced SSO or restrictive policies should be regarded as potentially affected. Both the finding and the advice come from the README of the Sentry triage Managed Agents quickstart in anthropics/claude-quickstarts.